During code review for a hackathon organizer's app, Mei finds a loop that sets up ten team rooms one at a time and wonders whether there is a faster way. The Zoom plugin's guide to the Zoom Windows Meeting SDK says to batch when possible, because Level 4 helpers, the deepest objects in the SDK's tree, exist specifically for performance. It labels the loop slow, since it makes 10 individual calls:

```cpp
for (int i = 0; i < 10; i++) {
    creator->CreateBreakoutRoom(roomNames[i]);
}
```

The guide's fast version collects the names in an `IBatchCreateBOHelper` transaction and commits them as 1 batch call:

```cpp
IBatchCreateBOHelper* batch = creator->GetBatchCreateBOHelper();
batch->CreateBOTransactionBegin();
for (int i = 0; i < 10; i++) {
    batch->AddNewBoToList(roomNames[i]);
}
batch->CreateBoTransactionCommit();
```

In both versions `creator` is the `IBOCreator` returned by `GetBOCreatorHelper()`.